Thirty days is the benchmark for marking orally shared information under a non-disclosure agreement: written marking within 30 days of the oral disclosure counts as standard. The question only arises if the NDA requires marking at all, and in that case the test is whether the requirement is workable. Both the test and the 30-day standard come from the screening checklist of triage-nda, a skill in the Legal plugin of Anthropic's knowledge-work-plugins repository.